**Four mistaken beliefs about task budget accounting**

A task budget is an advisory token allowance for an agentic loop, set through `task_budget` in `output_config`. It is a beta feature that needs the `task-budgets-2026-03-13` header and a supported model, for example `claude-opus-5-6` or `claude-haiku-5-5` on the Claude API. Four assumptions about its arithmetic are wrong.

**"The budget meters what I upload."** It meters what Claude sees: thinking, tool calls, tool results and text. Request payload size is a separate quantity.

**"Tool results are input, so they are free."** A new `tool_result` is content the model has not seen, so it is charged, together with the thinking, tool calls or text generated next. Only the earlier messages resent alongside it escape a second charge. A tool that returns 2,800 tokens of `npm audit` output costs the budget 2,800 tokens.

**"Adding up input tokens shows budget spend."** In a three-request security audit with a 100,000-token budget, the client sent roughly 20,820 input tokens while the budget lost 19,000. The user message was transmitted three times and the first assistant message twice, and each counted once. Prompt-cached input is no better as a gauge. The API response offers no remaining-budget field either, because the countdown is visible only to the model.

**"After I compact, everything so far counts as spent."** When client code replaces earlier messages with a summary, it passes `remaining`, computed as `total` minus the tokens spent. That spent figure covers only the messages removed from the history so far. Messages still being sent, and the summary itself, must be excluded, since the server counts those tokens on its own.